When the season ends, a ski resort's guest-concierge team wants to wipe the list of networks allowed to use Claude and rebuild it in autumn. The allowlist is on, and both cleanup attempts through the Admin API's IP allowlist endpoint (beta, header `anthropic-beta: admin-ip-allowlist-2026-10-22`) are refused.

The first attempt posts an empty `ip_ranges` to `POST /v1/organizations/ip_allowlist` and gets 400 `ip_allowlist_cannot_remove_last_range`. The team must keep at least one range, or have an admin or owner turn the allowlist off in settings first, because the API can't switch it.

The second attempt keeps only the headquarters range but is sent from the lodge. It gets 400 `ip_allowlist_would_lock_out`, since the new list omits the sender's own address. The fix is to include a range that covers the address returned in `current_ip`. Both refusals apply while the allowlist is on, and neither saves anything.